**Making sure a tenant's own API key is the one in use**

Passing a valid tenant key to the Claude Agent SDK does not by itself guarantee that the session runs on it. Check three places. The container should hold none of the host's credentials, whether as saved logins or inside managed settings. A proxy that injects the host's key needs that injection disabled for tenant sessions. Finally, provider variables take priority over a good tenant key, so exclude them from the container; `CLAUDE_CODE_USE_BEDROCK` is one example.